**Q: Command to launch the build-your-own exercise in agent-sdk-workshop?**

Run this from the root of Anthropic's agent-sdk-workshop repository:

```bash
./workshop breakout freeform
```

The exercise is called the Freeform breakout, and `freeform` is the name that the `./workshop` runner takes after `breakout`. Make sure your shell is at the repo root rather than inside the breakout's own directory. If you haven't configured anything yet, the runner warns that your system prompt is empty. That is expected, because Freeform's `config.py` starts as commented-out stubs with an empty prompt, and the warning tells you to fill that file in.